Is there a way to ask Claude Managed Agents (beta) to resend the text fragments that went by while a stream was down? There is not. Fragments of a live preview go solely to the connection that requested them, for as long as it is open, whether it reads the whole-session endpoint or an individual thread's endpoint. A client that reconnects can recover buffered (finished) events from the session's history, but the lost deltas stay lost. The limitation is known as no replay on reconnect.